**How to get a Google Cloud project onto Enterprise Frontier Safeguards**

This procedure applies to Enterprise Frontier Safeguards (EFS), in beta, on Google Cloud's Agent Platform.

1. **Contact Anthropic.** Access and the setup guide both come from your Anthropic account team, or from the Anthropic sales team when you have no account team. Open the conversation by telling them whether any Claude model in your projects has data retention or data sharing enabled.

2. **Ask about the Console-specific topics.** Anthropic's other EFS pages explain storage, keys, Transcripts, and Safety Cases as they work in the Claude Console. Put your questions on those four subjects to the account team, since you are deploying on Agent Platform.

3. **Meet the prerequisites for the data controls API.** This API is how a project's storage and key settings get set. It requires three things: a Claude Console organization that is not managed through a cloud provider, proof that you own every project that sends requests or holds a key or bucket, and approval from Anthropic to set keys and buckets. The setup guide explains how to satisfy each one.

4. **Set buckets and, optionally, keys.** Use the data controls API, itself in beta, to assign the project's Cloud Storage buckets. Cloud KMS keys are optional. Send these calls to the Claude API; Agent Platform is not where this API lives.

5. **Opt the project in.** A configured bucket sits unused until the project is opted in. Follow the opt-in instructions in the setup guide to have EFS start using it.